The "How to Get Support" guide in the Claude Help Center explains the options for getting further assistance. Anthropic points people to this guide when they are concerned about an email they received. It is the place to go instead of answering the email, because Anthropic's official marketing addresses are outbound only and have unmonitored inboxes.